A freelance media buyer runs ads for a chain of driving schools on Facebook, Instagram and Google. Each Monday he checks which ad sets and keywords are using up the budget, and he would like to do that review from Claude.

Two skills in the Windsor.ai for CRM & Pipeline plugin, listed in the Claude marketplace, cover his platforms, and both work through Windsor.ai. The `facebook-ads` skill analyzes and manages Meta Ads, meaning Facebook and Instagram ad placements, and is for questions about campaign, ad set or ad metrics. The `google-ads` skill analyzes and manages Google Ads, including campaign, ad group or keyword metrics such as cost, impressions and clicks. His ad set questions belong to `facebook-ads` and his keyword questions to `google-ads`. Each skill is described as managing the platform as well as analyzing it.